**So my teammate says uploading a file and "inlining" a file are different things in `ant`. I just want `report.pdf` uploaded. Which syntax is mine?**

Yours is the plain path. In the `ant` CLI for the Claude API, the upload command reads it from `--file`:

```bash
ant files upload --file ./report.pdf
```

Other `ant` flags that take a file path accept a bare path in the same way.

Your teammate is right about the distinction. Inlining means copying a file's contents into a field of the request body, and that is what the quoted `@` prefix is for. For example, `system: "@./prompts/researcher.txt"` in a stdin YAML document fills the `system` field with the text of that file. An upload through `--file` doesn't need the prefix.